**TypeScript: `for await` over `query()` throws "Operation aborted". What aborted it?**

In the TypeScript Agent SDK, that message arrives as an `AbortError`, and so does its sibling, `Claude Code process aborted by user`. Both mean the same thing: the query was aborted. Two causes are worth checking.

One is your own code. If you passed an `AbortController` as the `abortController` option and something called `abort()` on it, the loop throws one of these errors. When the abort wasn't intended, find where that call happens.

The other is the async generator you supply as the prompt for streaming input. If that generator throws, the loop also ends in an `AbortError`, even though nothing called `abort()` on your controller.